**A new operator service account: who can bill afterward**

The operator service account is the non-human account that bills a Linked billing (beta) app's customers. Shortly after a different one is selected, two request types stop billing customers: those using customer access tokens that the back end already holds, and those made as the earlier account. Requests made as the new account can still bill linked customers. The exception is an app with operator-only authentication turned off, where only customers' own access tokens can bill.